**How the quick first pass handles tasks and overflow**

The quick first pass screens configurations (combinations of Claude model, effort and thinking) on a subset of the eval. That subset is stratified, large enough for the chosen latency percentile, and retains the hardest tasks. When the pass can't hold every configuration, the ones with the highest measured cost and seconds per task are put off. List price is never the basis for that choice. Each model remains in the pass at its default settings, so no model is left out whole.